Six fake attendees are what Lucia needs to rehearse her webinar sign-up flow, and each one needs an email address. She runs a small events agency and has no wish to open six mailboxes and check them one after another.

The Zoom plugin's testing guide, found in Anthropic's knowledge-work-plugins repository, offers a tip for Zoom test users: email aliases made with a plus sign. Its examples are `testuser+1@company.com` and `testuser+2@company.com`. The addresses are written differently, yet they all route to one inbox, so Lucia can read the mail for every test user in one place.

The alias goes in the `email` field of `user_info` when a test user is created through the Zoom API, which requires an admin account:

```javascript
email: 'testuser+1@yourcompany.com',  // Use + alias
```

For the next user she changes the number after the plus sign.